The Quality Control Checklist for Initiation Reports, in the initiating-coverage skill of Anthropic's anthropics/financial-services repository, marks Citations & Sources as critical. Every figure cites a specific source with document name and date, every table cites a specific source with a document reference, and key statistics in the text have footnotes. A generic "Company data" is not enough. The report ends with a "Data Sources & References" page listing all sources by category, such as SEC Filings and Earnings Transcripts, each dated and, where applicable, hyperlinked.